`oncall-handoff` is the rotation-change skill in Anthropic's claude-tag-oncall plugin, run on a schedule or on ask. It posts the summary directly as the report, with every number linked to its source. The outgoing oncall can correct the report in place. The skill walks the incoming oncall through open items and, when they confirm, notes the acknowledgement at the top. On unattended runs the report leads with a run-summary block and a per-day chart.